**Someone told me the Zoom plugin's REST API skill has close to forty reference files, split into five groups. Did they have that right?**

They did. The `build-zoom-rest-api-app` skill in the partner-built Zoom plugin (anthropics/knowledge-work-plugins) describes its `references/` directory as 39 files covering all Zoom API domains. It arranges them under five headings: Core APIs, Communication, Infrastructure, Advanced and Additional API Domains. Core APIs includes `references/meetings.md`, Communication includes `references/team-chat.md`, Infrastructure includes `references/rooms.md`, and Advanced includes `references/graphql.md`. Additional API Domains is the longest group, with files such as `references/whiteboard.md` and `references/contact-center.md`.